# Worked Example: Following a Champion with the Common Room Plugin

Suppose a sales rep has the Common Room plugin installed in Claude and wants to act on job changes among contacts.

**Spotting the move.** The rep asks, "which of our champions changed jobs." The `watchlist` skill sweeps accounts and champions for changes since the last check: intent spikes, new people engaging, buyers who left and champions now at a new company. Each champion's new company is scored against the rep's ideal customer profile (ICP), and the items are ranked by what to act on. Follow-up passes to research, outreach or Contact Actions. The plugin's README notes that this sweep works well as a scheduled run.

**Learning the new company.** The `account-research` skill scopes itself to "My Segments," the rep's territory, and searches the web for recent news. If the company is not yet in Common Room, the skill finds it in Prospector. It maps the buying committee and offers candidates for the gaps. Depending on the request and data, it gives a full overview, an answer on one field, an honest sparse-data response, or MCP data combined with LLM reasoning.

**Writing the message.** From Common Room signals and web search hooks, `compose-outreach` drafts an email, a call script and a LinkedIn message, fitted to the rep's company positioning when that is available. It can enroll the champion in the right sequence, and the rep can review and edit the RoomieAI messages first.

**Acting on several people.** For a group, `contact-actions` builds an audience from named contacts, a segment, a filter or a signal, adds exclusions, and previews the count and a sample. One approval enrolls them in a sequence or campaign, adds them to a call list, or exports them to the CRM. Results come back per contact, with fixes for failures.